**Q: The Claude API cost workflow has a small built-in eval recipe. I want something more thorough before we risk lowering effort. Is there a command for that?**

Use this one:

```
/claude-api build-eval
```

It builds a fuller eval (a test of output quality on your tasks) than the minimal recipe inside the cost-optimization workflow. It also satisfies the eval prerequisite. Tradeoff levers such as effort, budgets and model choice exchange cost for intelligence, so one tagged *needs an eval* stays a proposal until an eval exists to check it against. A cost report with that gap names `/claude-api build-eval` in its closing section on next steps. Once the eval is in place, the shortlisted levers can be measured against it one change at a time.